**Keeping every stored memory file, with or without an audit trail**

Two routes keep a self-hosted Claude Managed Agents (beta) worker from removing anything in a memory store. If the plan is to allow deletions later, pick the mode that evaluates them as `"enabled"` would but merely records them in the log; that mode is `"log_only"`. If deletions are simply unwanted, pick `"disabled"`, which never issues one. Both are values of the `EnvironmentWorker` delete-propagation option, named `memorySyncDeletions` in TypeScript, `MemorySyncDeletions` in Go and `memory_sync_deletions` in Python.

```typescript
new EnvironmentWorker({ client, environmentId, environmentKey, workdir: "/workspace", memorySyncDeletions: "disabled" })
```